**Once the Claude apps gateway is live, all model traffic has to go through it, right?**

No. The gateway does not enforce that it is the only path to a model. A developer who holds their own credential can still call the provider directly. Closing that route is a network policy decision, for example blocking egress to `api.anthropic.com` from everything except the gateway.

That block has a side effect. The WebFetch domain safety check in Claude Code calls `api.anthropic.com` from each developer's machine, so it breaks when the egress is closed. To disable the check, add this to the managed policy:

```yaml
skipWebFetchPreflight: true
```